**The budget ran out during a bulk price update**

Halfway through repricing a hotel chain's rooms, the Claude Managed Agents agent reached its budget and halted. The developer's cleanup code treats any halt as "all activity has ended" and begins rolling prices back.

That assumption is unsafe in a session with async tools, the beta feature (select models, header `managed-agents-2026-04-01`) in which the agent writes scripts that call its tools while it continues. A **stop** halts the agent and usually leaves its scripts open. The budget, a refusal, and many errors all cause a stop.

A script is open until the server ends it, or until its code has completed and none of its calls is open, and a call is open until it has a result. The cleanup code should allow for pricing calls that remain open after the stop.